**Model policy blocks the model I named in `CLAUDE_CODE_AUTO_MODE_MODEL`. What happens?**

Your actions still get reviewed, just not by the model you named. When a model policy excludes the model in `CLAUDE_CODE_AUTO_MODE_MODEL`, Claude Code auto mode uses the default classifier model, which is usually Claude Sonnet 5. The classifier is the model that reviews actions so that you aren't prompted for them.

To fix it, set the variable to the full ID of a model that the policy allows. Before that, rule out the two causes checked earlier: `Auto mode server` showing `Enabled` in `/status`, and an Anthropic-configured classifier model in the debug log. The variable works on Claude Code v2.1.302 or later.